**The Duplicates step in a Claude Desktop zip file import**

The **Duplicates** step appears after a zip file import finishes in Claude Desktop for Claude for Government. It lists any project you created yourself on the new computer that has the same name as one in the export zip file. **Keep separate** keeps the imported project whole. In this step, **Merge into existing** moves the imported project's chats and memory into yours, leaves the files in a folder outside your project, and drops the instructions if your project has its own.